An analyst who had moved from a subsidiary to the parent company opened Claude Enterprise and couldn't find the project and custom skill he had built the month before. His company ran two Claude Enterprise organizations, and he was now a member of the other one. An organization is the boundary around members, groups, settings, and data, and organizations don't share content. Projects, conversations, artifacts, and custom skills created in one can't be reached from another. Organization settings don't carry over either, so an option his old admin had switched on had no effect in the new place. There is one exception: very large deployments can run a linked parent/child organization structure, which softens parts of this separation, though only parts.